**I'm new to this. Don't I need a compiler installed before srt can block Unix sockets on Linux? And what happens on a machine that is neither x64 nor arm64?**

No compiler is needed. Anthropic Sandbox Runtime (srt) includes pre-built static `apply-seccomp` binaries and pre-generated BPF (Berkeley Packet Filter) filters for x64 and arm64, so its Linux Unix socket blocking requires no compilation tools or external dependencies at runtime. `apply-seccomp` is the helper that applies the syscall filter to your command.

Those two architectures are fully supported, and others are not currently supported. On an unsupported architecture you can still use sandboxing by setting `allowAllUnixSockets: true` in your configuration, but the sandbox then runs without Unix socket blocking.